General skill at writing prompts is broader than the set of techniques particular to Claude, and Anthropic points to a different resource for it. The Claude techniques and model-specific tuning advice live in the "Prompting best practices" documentation page. For the wider craft, the place to look is a blog post at claude.com/blog/best-practices-for-prompt-engineering, called "best practices for prompt engineering."